**For on-call scheduling, which clock matters on a Safety Case: the case's own date or the one in a reminder notice?**

Track the Safety Case's own window. In Enterprise Frontier Safeguards (beta), you have 7 calendar days to respond to a Safety Case, counted from the `created_at` value in the Safety Case file.

A Safety Notice, which is a message Anthropic sends about your cases or organization, has a `respond_by` field. It says when Anthropic asks for an answer to that notice, and it can be `null`. Whatever it holds, it doesn't extend the 7 days. A case with `created_at` of `2026-11-23T18:42:07Z` is due by `2026-11-30T18:42:07Z` regardless of any notice.